Which finished job belongs to which request? A crossword app's developer has Claude testing three packages at once and has started minting job numbers to match them up. No extra identifier is needed with async tools on the Claude Messages API. One call gets a running result first, saying that work has begun, and a final result later, and both `tool_result` blocks carry the same `tool_use_id`. Anthropic's Python async tool loop example uses that ID as the key of both tracking dicts:

```python
running: dict[str, futures.Future[str]] = {}
packages: dict[str, str] = {}

packages[tool_use_id] = package
running[tool_use_id] = executor.submit(run_tests, package)
```

`running` holds the future of each background job, and `packages` holds the package name. When a future is done, the loop takes its key, deletes both entries, and builds the final result with that `tool_use_id`.